# A retry loop that can never succeed

Picture an error handler that resends every failed request to `claude-sonnet-5-5` a few times. For one kind of failure, each attempt is rejected exactly like the first: the history carries an edit your code made before a thinking block, and resending carries that edit along. Deleting just the block that the response points to also falls short, even though the response suggests it. This failure is the Claude API's 400 "The block is bound to a different conversation," raised by preserved thinking's prefix check, which tests whether content before a block has changed.